So that an owner's correction, made one time, holds across every skill, Anthropic's Small Business plugin has drafting skills read one shared file. A built skill that writes an email, post, reply or letter as the owner must consult it before drafting, and must be entered in the file's reader table. That file is the voice profile, `shared/voice-profile.md`, which a `SKILL.md` reaches by a path going two levels up. The requirement is set in the plugin's authoring reference, `skill_authoring.md`.